**I work in HR, and I figured Claude was either a tool for technical people or something meant to take over my job. Which is it?**

Neither. Claude applies across roles, including sales, marketing, finance, HR, legal, research, and beyond, so your field is squarely among its uses. It is also designed to be a collaborator, not a replacement. The best results come when you bring your own expertise, context, and judgment to the conversation.

A simple way to begin is to pick one recurring task from this week, such as drafting an email or summarizing meeting notes, and try it with Claude. Explain the situation as you know it, assess the response, and iterate until it meets your needs.